**Claude gave me a great answer in VS Code and I don't want to lose it. What are my options for keeping it, or the entire chat?**

The Claude Code VS Code extension gives you three ways, and the slash commands go in the prompt box.

To copy one response, hover over it and click **Copy response**. Typing `/copy` copies the latest response.

To mark a response so you can come back to it, hover over it and click **Bookmark response**. Later, type `/bookmarks` and select one to reread the current session's bookmarks next to the conversation.

For the whole conversation, type `/export`. It copies the conversation as plain text or saves it to a file.